Gathering vast amounts of threat data is something security teams can do, but quickly identifying and acting on the most critical issues is where they struggle, according to Anthropic's case study of Stairwell. At Stairwell, a cybersecurity company that uses Claude, VP of Engineering Ben Smith said that "simplifying and summarizing complex data" was the company's "number one problem."